**Q: If I deploy dev, staging and prod copies of the riv2025-long-horizon-coding-agent-demo stack, each one gets its own EFS filesystem, right?**

Right. The AWS CDK stack in the archived anthropics/riv2025-long-horizon-coding-agent-demo repository can be deployed as separate stacks by passing `-c environment=...`, and each environment gets its own ECS cluster, its own EFS filesystem, its own log groups and isolated resources. The infrastructure README gives one command per environment, with explicit `cpu` and `memory` values for staging and larger ones for production:

```bash
cdk deploy -c environment=dev
cdk deploy -c environment=staging -c cpu=2048 -c memory=8192
cdk deploy -c environment=prod -c cpu=4096 -c memory=16384
```

In these options, 1024 CPU units equal 1 vCPU and memory is given in MB.